A new firmware developer, Wen, has a laptop and a lab workstation. Her team told her that Claude Code should use the company's model provider and settings, and she was about to copy a colleague's configuration files.

Her organization manages Claude Code from the Enterprise Admin Console, so the settings arrive when she signs in. She needs the `claude` command at 2.1.336 or later, and a later version for some in-app cloud sign-in methods. In the terminal she runs:

```text
claude auth login
```

The browser may ask her to sign in with her email. She selects her organization and clicks **Authorize**. If the browser shows a code, she pastes it into the terminal. Then she closes any open Claude Code sessions and runs:

```text
claude
```

The sign-in is done on each computer she uses, so Wen repeats these steps on both machines.